In an office where all traffic passes through a company proxy, an administrator hears that Claude Code updates keep breaking off. Some staff see `The connection dropped while downloading the update`, and others see `Download timed out: exceeded the total deadline`.

One set of steps serves both messages. First, run `claude update` again, and for the timeout, do it from a faster or less throttled network. Second, where the network requires a proxy, set the `HTTPS_PROXY` environment variable before launching the installer or `claude update`. Third, if the corporate proxy goes on closing the transfer, ask the network team to let the full download from `downloads.claude.ai` through.

In this office the variable is already set and the cut-offs persist, so the administrator files the request with the network team.